**Finding paths and context from a hook script**

A bash script run as a Claude Code command hook can locate what it needs through its environment. The project root comes from `$CLAUDE_PROJECT_DIR`, and the plugin's own directory comes from `$CLAUDE_PLUGIN_ROOT`. To detect a remote context, the script checks whether `$CLAUDE_CODE_REMOTE` is set. To persist environment variables, which only a SessionStart hook can do this way, it writes to `$CLAUDE_ENV_FILE`. Anthropic's hook-development skill documents these four variables.

```bash
cd "$CLAUDE_PROJECT_DIR"
```